**Looking at my logs, one conversation in the TypeScript thread helper gets `thread_not_found` and then a full upload on every single turn. What's going on?**

That pattern points to a conversation the API can't store. Message threads (beta, Messages API) are best-effort server-side storage: on `thread_not_found`, the SDK helper replays, meaning it sends the whole conversation again in a new thread. If the continue request right after that replay also returns `thread_not_found`, the default helper ends up replaying in full on every turn.

Create the helper with `continue_unthreaded` and it instead sends that turn and every later one without `thread`:

```typescript
const thread = client.beta.messages.thread({
  model: "claude-opus-5-6",
  max_tokens: 16000,
  unsupportedRequestBehavior: "continue_unthreaded",
});
```

The Python equivalent is `unsupported_request_behavior="continue_unthreaded"`.